A family-history hobby app lets Claude search two archive websites. In a test run, Claude submits a search form on an approved archive and the browser lands on a third site that the developer's allowlist function would have rejected.

The allowlist is a URL policy in the browser toolset, a beta feature of the Claude Platform Python and TypeScript SDKs. A URL policy examines only the URL in a `navigate` call. Clicked links, submitted forms, redirects, and the images or scripts an allowed page loads never pass through it.

Block the unwanted hosts with egress rules on the browser's container. A driver that supports request interception can add a second check in its request hook, the function the automation library calls ahead of each request. A hook registered with Playwright's `context.route` still misses WebSocket handshakes, service-worker requests and redirect hops.